**Playground plugin templates: which ones ship with it?**

The playground skill in Anthropic's Playground plugin includes four templates for common playground types. They are named `design-playground`, `data-explorer`, `concept-map` and `document-critique`. A playground here means a self-contained HTML file with interactive controls, a live preview and a prompt output that can be copied back into Claude. The four templates cover different kinds of work: `design-playground` is for visual design decisions, `data-explorer` is for data and query building, `concept-map` is for learning and exploration, and `document-critique` is for document review.